**How do I ask Claude for low effort from Python?**

Say product reviews are being tagged as positive or negative with `claude-haiku-5-5`, and the Claude API call should run at low effort. The setting is nested: the value `"low"` goes under the key `"effort"`, and that dictionary is passed to `client.messages.create(...)` as `output_config`, next to `model`, `max_tokens` and `messages`.

```python
import anthropic

client = anthropic.Anthropic()
response = client.messages.create(
    model="claude-haiku-5-5",
    max_tokens=1024,
    output_config={"effort": "low"},
    messages=[{"role": "user", "content": "Positive or negative? 'The battery died in a day.'"}]
)
```